Strict parsing is the house style at a robotics company, so its service that charts Claude security controls by category declares a closed enum and rejects the whole payload on an unrecognized value. That design would turn a new category into an outage.

The category is the `section` field on each control returned by the Security posture endpoint of Claude Platform's Compliance API (`GET /v1/compliance/organizations/{organization_id}/security_posture`). It has 10 values: `identity_access`, `data_privacy`, `capabilities`, `connectors_integrations`, `chats_desktop_mdm`, `cowork_admin_console`, `cowork_desktop_mdm`, `claude_code_admin_console`, `claude_code_managed_settings` and `healthy_adoption`. More can be added, and an unknown value should be treated as a section of its own.

Keeping the field as a string gives that behavior directly. In Python, with the response parsed into `posture`:

```python
from collections import Counter

per_section = Counter(c["section"] for c in posture["controls"])
```

A new value then becomes one more bar in the chart.